Error `cmek_key_unreachable`, returned by the Messages API on Claude Platform with status 503, signals that the key management service holding the workspace's customer-managed key (CMEK) can't be reached. A CMEK is your own key in AWS KMS, Google Cloud KMS, or Azure Key Vault, available through Enterprise Frontier Safeguards (beta) or Enterprise Data Controls. You can retry requests that fail with this code. The underlying fix is to restore access to your key management service.